**When evidence and a second model's advice disagree in Claude Code**

Suppose a Claude Code main model, such as Sonnet 4.6 or later or Opus 4.6 or later, tries a step that a second model suggested and the step fails, or it opens a file whose contents do not match what the advice claimed. In either case Claude points out the disagreement and adjusts its course. Outside such conflicts, it usually applies the recommendations. This is how Claude treats guidance from the advisor tool, the deprecated Claude Code feature for consulting another model during a task.